A credential that Terraform ends up storing blocks a pull request to the Anthropic Terraform provider at Important severity, just as a breaking change does, unless the pull request explains why the attribute cannot be made write-only. The write-up differs from a compatibility finding in two ways. It cites the Secrets rule rather than one of the break classes, and the reviewer does not need to ask for a case in `tools/tfcompat`, the compatibility tool that CI runs. This instruction comes from REVIEW.md in anthropics/terraform-provider-anthropic.